**Linking a document's creation to its version history**

Matching the creation of a Claude Security knowledge document to an entry in that document's version history requires the ID of the version that the creation produced. In the Claude Compliance API activity feed (`GET /v1/compliance/activities`), the `claude_security_knowledge_document_created` event supplies that ID, a value like "memver_...", in the `memory_version_id` field. Code that reads the feed should not assume the field is always there, because it is optional and is left out on the rare events for which no version identifier is available.